**An error message that shows the way out**

"Field 'signature_date' not found. Available fields: customer_name, order_total, signature_date_signed" tells its reader both what went wrong and which values are valid. Claude, reading such output from a script bundled in an Agent Skill, has the information it needs to repair the problem in its plan. For that reason, authors who use the plan-validate-execute pattern, where a script checks a structured plan ahead of execution, should make their validation scripts verbose and their error messages specific.